**Same model, same tools, new instance each round**

If a writer agent has tools such as `web_fetch` and `read`, the agent that checks its work has them too and runs on the same model. A new, stateless checker is spun up each time the writer finishes a turn. When one or more rubric criteria come back as failed, the explanation travels straight back to the writer to drive the following draft. This checker is the grader of Outcomes, a feature of the Claude Managed Agents beta.